Among the reference topics for MCP tunnels in Claude Enterprise, Setup repairs is the one that covers running setup a second time and revoking a certificate authority (CA) that is no longer in use. A CA is the credential that signs the server certificate, which in turn identifies your proxy to Anthropic. When the tunnel stack's setup component creates the certificates, it works with a setup token, which lets it add, view, and revoke the tunnel's CAs. An Owner or Primary Owner creates that token in claude.ai with a lifetime of 1 or 7 days, and it works for one tunnel only.